`client.messages.stream()` is the Anthropic Python SDK call that streams a Claude reply from the Messages API. It accepts the same arguments as `client.messages.create()` and goes inside a `with` block. Looping over `stream.text_stream` then yields the reply a few words at a time. The client, made with `anthropic.Anthropic()`, reads its API key from the `ANTHROPIC_API_KEY` environment variable.

```python
import anthropic

client = anthropic.Anthropic()
question = "Explain what a load balancer does, in three short paragraphs."

with client.messages.stream(
    model="claude-opus-5-5",
    max_tokens=1024,
    messages=[{"role": "user", "content": question}],
) as stream:
    for text in stream.text_stream:
        print(text, end="", flush=True)
```